**Q: Okay, I've got a list of little summaries from Claude, one for each piece of my documents. How do I tell Claude to stitch them together?**

Put them all into one prompt and explain what they are. The meta-summarization example in the Claude Cookbook guide "Summarization with Claude" (August 7, 2024) joins the list in Python, and its prompt opens like this:

```python
final_summary_prompt = f"""
You are looking at the chunked summaries of multiple documents that are all related. Combine the following summaries of the document from different truthful sources into a coherent overall summary:
{"".join(chunk_summaries)}
"""
```

The full prompt continues with the required sections and output format. It is sent as the user message in a `client.messages.create` call to `claude-sonnet-5-5`, with `system="You are a legal expert that summarizes notes on one document."`